Everything at Rahul's logistics firm lives on a GitLab server in the company's own data center, including its collection of Claude Code plugins. Assuming that only GitHub would work, he has started scripting a mirror that copies the repository there every hour.

The mirror is unnecessary. Claude Code's `extraKnownMarketplaces` setting registers plugin marketplaces, and its `git` type works with any git hosting service, including self-hosted GitLab and Bitbucket. Where the `github` type takes a `repo`, the `git` type takes the repository's `url`, so Rahul points it straight at the internal server:

```json
{
  "extraKnownMarketplaces": {
    "logistics-plugins": {
      "source": {
        "source": "git",
        "url": "https://gitlab.example.com/tools/plugins.git"
      }
    }
  }
}
```

In a repository's `.claude/settings.json`, this entry takes effect only after the developer accepts the workspace trust dialog for that folder.